Building a newsletter for database administrators, a developer keeps his research prompt in one file and his model and tool settings in another, and the two drift apart. He wants one reviewable file that describes the whole agent.

In Claude Managed Agents, the agent definition does that. As the Field monitor quickstart shows, it is markdown with YAML frontmatter for `name`, `description`, `model`, `mcp_servers`, `tools` and `metadata`. The instructions go in the markdown body below the frontmatter.

```markdown
---
name: Field monitor
description: Scans software blogs for a topic and writes a weekly what-changed brief.
model:
  id: claude-opus-5-6
  effort: low
mcp_servers:
  - name: notion
    type: url
    url: https://mcp.notion.com/mcp
tools:
  - type: agent_toolset_20260401
  - type: mcp_toolset
    mcp_server_name: notion
metadata:
  template: field-monitor
---

You track a fast-moving technical field.
```

Configuration sits between the `---` lines, and the prompt text follows them.